**Q: I'm new to this kit. When the support-desk example turned diagnostics into a tool, was any of it tested without spending model calls?**

Yes. In the as-tool run of the support-desk example in anthropics/single-agent-loop-kit, where the log-reading `diagnostics` subagent became a tool, 5 tests in `tests/test_diagnose_device.py` checked it with no model at all. They confirmed three behaviours. A call with no serial number is refused before any model call is made. An empty result counts as an error. A malformed result comes back marked low confidence with a caveat, and malformed covers four cases: a result that is prose, one that misses a field, one with a bad confidence value, and one with an extra field.